**I'm new to Zoom's Video SDK and would love subtitles showing while people talk in my browser app. How do I switch that on, and where does the text come from?**

The feature is called live transcription. The Zoom plugin's Video SDK for Web reference (anthropics/knowledge-work-plugins) shows a dedicated client for it, obtained with `client.getLiveTranscriptionClient()`. You call `startLiveTranscription()` to begin and `stopLiveTranscription()` to end. The captions come through the `caption-message` event on the main client, and each payload carries a `displayName` and the caption `text`.

```javascript
const transcriptionClient = client.getLiveTranscriptionClient();

await transcriptionClient.startLiveTranscription();

client.on('caption-message', (payload) => {
  console.log(`${payload.displayName}: ${payload.text}`);
});

// Later
await transcriptionClient.stopLiveTranscription();
```

`client` is the session client created with `ZoomVideo.createClient()`. Replace the `console.log` with code that renders the caption in your own interface.